**Q: My cloud provider knows a model by a different name than the ID my agents use. How do I translate that on a self-hosted Claude Managed Agents server?**

Use `inference.model_id_overrides`, a map from a model ID to the exact ID that the provider expects. It works with the `bedrock`, `vertex`, and `foundry` providers only. On `foundry`, the ID on the right is a deployment name. With placeholders:

```yaml
inference:
  provider: foundry
  model_id_overrides:
    <model ID>: "<deployment name>"
```

The setting has no default. It is also file only, so there is no environment variable for it, and it goes in the server's YAML settings file. The `gateway` provider has its own map, `inference.gateway.model_map`.